**Q: I set Authentication to None on a Claude for Government connector, and now I hear the MCP server might prompt for a login after all. Will members be locked out?**

In Claude Desktop, a sign-in request doesn't stop them at that point. **None** is the option intended for a Model Context Protocol (MCP) server that needs no sign-in, but if the server asks for sign-in anyway, Claude Desktop lets each member sign in. When you know ahead of time that the server needs credentials, the **Authentication** setting has three other options: **Header (shared secret)**, **OAuth (members sign in)** and **OAuth (pre-registered app)**.